A proxy auto-configuration (PAC) script may route each host differently, yet inference requests, a session's own remote MCP connections, and Code session web fetches and plugin installs still share a single proxy. That proxy is whichever one was resolved for the inference endpoint, because the Claude Code engine (the agent) in Claude Desktop on 3P doesn't re-evaluate PAC rules per host. GitHub gets separate handling in local Code sessions: the app queries the script for GitHub's hosts and, following the `egressProxyPacUrl` rule, puts hosts marked direct into `NO_PROXY`.